**Q: Null `previous_fix_held` in the claude-for-manufacturing register: what's shown?**

One of two phrases appears, *no prior fix on record* or *history not searchable*, and the row's `recurrence` value decides which. The Quality Register page of the claude-for-manufacturing plugin never reads a null here as held. Under the quality register record contract, `previous_fix_held` is a boolean or null written by the `ncr-writeup` skill, and it is null when there is no prior record or no searchable history. `recurrence` is a required enum that `ncr-writeup` copies unchanged from the nonconformance report (NCR).